A man planning to open a café in a Lithuanian town needs the rules that apply to him: the laws themselves, and whatever the local municipality and state bodies have published. Court judgments matter less to him at this stage.

Vasara, a plugin in the Claude marketplace for Lithuanian and EU legal research, has a group of tools for legislation and official sources. They are `search-laws`, `search-legal-acts`, `search-legal-sources`, `search-municipalities-documents`, `search-organization-documents` and `search-organization-websites`. The plugin also has a tool named `get-legal-research-instructions`. These suit his goal because Vasara searches national legislation, EU regulations and directives, and can check guidance from state authorities and municipalities. The plugin only reads, so it won't submit anything for his café. It requires a Vasara account, free or paid.